# How to Find the Authorization Server from an MCP Client

This procedure applies to Model Context Protocol (MCP) clients on HTTP-based transports that follow the authorization specification, version 2026-07-28. Your client is an OAuth 2.1 client making protected resource requests for a resource owner. The protected MCP server is an OAuth 2.1 resource server, which answers requests that use access tokens. The tokens come from an authorization server, and discovery of that server happens in two parts.

**Step 1: Learn which authorization servers belong to the MCP server.** Use OAuth 2.0 Protected Resource Metadata (RFC 9728). MCP servers MUST implement it, and they advertise their associated authorization servers through it. MCP clients MUST use it for authorization server discovery. This example 401 response from an MCP server carries a `resource_metadata` URL in its `WWW-Authenticate` header:

```http
HTTP/1.1 401 Unauthorized
WWW-Authenticate: Bearer resource_metadata="https://mcp.example.com/.well-known/oauth-protected-resource",
                         scope="files:read"
```

**Step 2: Learn the authorization server's endpoints and capabilities.** Authorization server metadata discovery supplies this information, and two mechanisms exist for it:

- OAuth 2.0 Authorization Server Metadata (RFC 8414)
- OpenID Connect Discovery 1.0

Implement both in your client. An MCP authorization server MUST provide at least one of the two, which means a conforming server may offer only one. MCP clients MUST support both in order to obtain what they need to interact with the authorization server.

**Step 3: Check your work against the detailed rules.** The two parts above give the outline. The MCP specification also defines normative requirements under the heading Authorization Server Discovery, and implementations MUST follow them.